Scan the programmatic tool calling model lists for the Claude API, Claude Platform on AWS, Claude Models on Google Cloud (Anthropic managed), and Microsoft Foundry (hosted on Anthropic), and you find several Fable, Opus, and Sonnet versions but a single Haiku entry. The entry is identical on every platform. For having a Haiku model call tools from code it writes and runs in a container via the Messages API, the listed model is Claude Haiku 5.5.